**So I'm curious, what does a model "fixing its own mistake" look like in MCP? A concrete walkthrough would help.**

SEP-1303, the Model Context Protocol proposal created 2025-08-05 (status Final), illustrates it with a flight tool. The model calls `book_flight` with `departureDate: "12/12/2024"`. The server replies with a Tool Execution Error (a tool result marked `"isError": true`) whose text reads "Dates must be in the future. Current date is 08/08/2025". That message gives both the rule and the current date, and the model sends a corrected request:

```typescript
request: {
  method: "tools/call",
  params: {
    name: "book_flight",
    arguments: {
      departureDate: "12/12/2025"  // Future date
    }
  }
}
```

The SEP is a historical record; the current MCP specification is authoritative.